To learn who can use a Claude design system, which one is the default, or to rename or delete one you own, a single page covers it. It shows yours, ones shared with you and organization-wide ones, with a Usable by column, a Default badge and a row menu that also opens and shares your own. Reach it through Settings > Design systems, or via Manage design systems at the bottom of + > Design system. Team and Enterprise owners can additionally set or remove the default in Organization settings > Artifacts, which displays all organization-shared design systems. The feature is a beta on Pro, Max, Ultra, Team and Enterprise.